Claude for Word, Anthropic's Microsoft Word add-in for Pro, Max, Team, and Enterprise plans, can be asked to check a document for internal consistency and quality. Example prompts include "Flag inconsistent defined terms and broken cross-references," "Check the numbering scheme for gaps," and "Is the same party referred to by different names anywhere in this document?" For litigation filings or audit-critical documents, the add-in is not recommended without verification.